**Worked Example: Putting a Reading-Club App Online with Ample Computer**

Suppose a developer has written a small web app that tracks what a reading club has read. Ample Computer, a hosting plugin in the Claude marketplace, lets Claude put it online. The steps below follow the abilities that the plugin's listing describes.

**Deploying.** The developer shares the code with Claude. Claude deploys it and publishes it with a live web link, and the developer sets up no servers, Docker or cloud dashboard. Describing the app to Claude instead of sharing code is the other way to start.

**Naming.** Claude gives the app a memorable name, which produces a link in the form yourapp.ample.run.

**Storing data.** The book list needs a database. Claude can create one in Postgres, MySQL, Redis or MongoDB and connect it to the app, and here the developer picks Postgres. The plugin's database tools are `ample_database_create`, `ample_database_get`, `ample_database_list` and `ample_database_delete`.

**Recurring work.** The club wants a summary each night. A scheduled job is a task that runs on a timer, and the listing gives a nightly report and an hourly cleanup as examples. If the club later wanted a bot or a background worker, Claude could create a server, run commands on it and keep that process running.

**Changing the app.** Claude updates the hosted app each time the developer makes a change. If one of those deploys fails, Ample Computer tells Claude what went wrong, who needs to fix it and how. Claude can also read the build logs and app logs.